A cloud administrator at a retailer created an OAuth client in Google so that developers could log in with their work accounts from their coding tool. She entered its secret in her company's settings and now wants to know where that secret travels when someone logs in.

The feature is in-app Google sign-in for Claude Code in the terminal, used under an Enterprise Admin Console connection. With it, Claude Code sends data to Google at `oauth2.googleapis.com`: the authorization code of that Google sign-in, its tokens, and the organization's **Google OAuth client secret**.

This exchange comes in addition to the traffic with Anthropic for the organization sign-in and settings, which uses `api.anthropic.com` and `platform.claude.com`. Her list of hosts for developers who use in-app Google sign-in therefore gains `oauth2.googleapis.com`.